How do you make a session that is already running in Claude Managed Agents (beta) start asking for approval? Switching the agent's permission policy to `always_ask` through an agent update won't reach it, because only sessions created after the update pick up the change. The running session still holds the toolset configuration from the moment you created it. The operation that changes an existing session's policies is an update to that session's tools.